Daniel's team gave their coding agent written instructions about authentication on endpoints. His manager asks whether that now guarantees no session will ever break the rule.

It does not, according to Anthropic's AI-native SDLC playbook. The playbook classes a skill, a SKILL.md folder describing a policy for Claude, as an advisory control. It raises the likelihood that Claude follows the policy while writing code, yet no mechanism compels a session to comply.

For a policy that has to hold every time, the playbook says to put something deterministic behind the skill. One option is a hook that blocks the action. Another is a review pass that checks the policy again at the PR. In the playbook's words, "The skill makes violations rare and the hook makes them close to impossible." Daniel keeps the skill and adds one of these backstops.